**Sending version, beta and workspace values when deleting a vault**

A request that deletes a vault in the Claude API can carry a version string, a list of beta values and a workspace ID, each in its own header. The version string travels in `anthropic-version`. The beta values, an array of type `AnthropicBeta`, travel in `anthropic-beta`. The workspace ID is a string sent in `anthropic-workspace-id`. These are the three headers that the beta Delete a Vault endpoint, `DELETE /v1/vaults/{vault_id}`, accepts and lists as optional.